**Plugin response has several IDs. Which is which?**

The prefix tells you. In a plugin object from the Claude Enterprise Plugins API, `id` starts with `plugin_` and `marketplace_id` starts with `marketplace_`. Two fields hold version IDs, both starting with `pluginver_`: `served_version_id` names the version members are served, and `latest_version_id` names the newest version. When those two differ, a newer version exists that members are not getting.

A related boolean, `served_version_pinned`, reads `false` until the plugin is pinned and stays `true` afterward. Setting the served version through `POST /v1/organizations/plugins/{plugin_id}` sets the pin, which holds back your own later uploads from being served.